Crew rosters at a regional ferry operator come from a scheduling agent, and its developer wants to decide how the model's thinking is requested, with a known number of tokens set aside for it. The agent lives on a self-hosted Claude Managed Agents server, so the choice is made in the server's settings file.

In the model's `models.settings` entry, `thinking` selects the thinking mode that the server requests. It takes one of two values, `enabled` or `adaptive`. The companion field `thinking_budget` is a token count that the server sends with `thinking: enabled`, which makes that pairing the one to use here:

```yaml
models:
  settings:
    roster-model:
      fast_supported: false
      thinking: enabled
      thinking_budget: 12000
```

`roster-model` is the operator's own added ID, which is why the required `fast_supported` appears too.